**One folder in, one reconciliation out**

A finance analyst at a furniture manufacturer has March's staffing files scattered across his downloads, his desktop, and an email thread. He wants Claude to compare them and leave the result somewhere he can find it.

Claude Cowork handles this with a working folder. He drags the files he will use (the Workday export, the headcount plan, and the payroll register) into a single folder and gives Claude access to it in the Claude desktop app. The folder might look like this:

```
FY26-Close / Headcount / March
  workday-roster-2026-03-31.xlsx
  FY26-headcount-plan-v4.xlsx
  payroll-register-mar.xlsx
  cost-center-map.csv
```

Claude reads its inputs from that folder and writes the finished headcount reconciliation back to it, so the output sits beside the files it was built from.